A B2B post on LinkedIn has to suit a casual platform while still sounding professional, and any reader should be able to follow it. One worked calibration for this sets formality at LOW-MEDIUM, raises energy to HIGH with a bold statistic up front and short sentences, and keeps technical depth LOW by talking about outcomes. These are the tone settings annotated on the rewritten LinkedIn post, for a fictional company, among the brand-voice-enforcement skill's examples in the Brand Voice plugin from Tribe AI.